# How to Read a Deployment's Schedule with the Anthropic Terraform Provider

The `anthropic_beta_deployment` data source in the Anthropic Terraform provider (public beta) looks up a Claude Managed Agents deployment, which is a configured instance of an agent. Its `schedule` attribute is null for a manual-only deployment. For a scheduled one, `schedule` nests a `cron` object with four read-only attributes: `expression`, `timezone`, `last_run_at` and `upcoming_runs_at`.

Look the deployment up by `deployment_id`, then output the attributes you need. This configuration assumes the deployment has a schedule.

```hcl
variable "deployment_id" {
  type = string
}

data "anthropic_beta_deployment" "example" {
  deployment_id = var.deployment_id
}

output "timezone" {
  value = data.anthropic_beta_deployment.example.schedule.cron.timezone
}

output "last_run_at" {
  value = data.anthropic_beta_deployment.example.schedule.cron.last_run_at
}

output "upcoming_runs_at" {
  value = data.anthropic_beta_deployment.example.schedule.cron.upcoming_runs_at
}
```

Start with `timezone`. Expect an IANA timezone identifier, for instance "UTC" or "America/Los_Angeles".

Next, read `last_run_at`, which records when the latest scheduled run actually started. A null value means that no scheduled run has completed yet. Manual runs leave the value unchanged, so triggering the deployment by hand will not show up here. The value also survives archiving.

Finish with `upcoming_runs_at`, a list of strings holding as many as 5 timestamps for the next cron occurrences. Both active and paused deployments return a non-empty list. For a paused deployment, the timestamps show what the schedule would do if it were unpaused, so check the top-level `status` attribute (`active` or `paused`) before treating them as planned runs. The list becomes empty once the deployment has been archived and `archived_at` is set.